A user whose account lives in a sovereign Microsoft cloud may open the Claude Office add-in on Outlook for Mac while the Entra app behind it is registered in the commercial cloud. To correct that mismatch, the admin registers the app in `portal.azure.us` and sets the `graph_cloud` manifest key, for example:

```
graph_cloud=us-gov-high
```

According to the claude-for-msft-365-install plugin's Entra app guide, this mismatch is almost always what lies behind the Outlook for Mac error raised when the host's auth broker can't complete, which appears as `Tag: 9n156`.